`gap` is a field in TRES Finance reconciliation results, and the `tres-recon-gaps` skill in the TRES Finance plugin for Claude Code defines it as the calculated balance minus the historical balance:

```
gap = calculatedBalance − historicalBalance
```

The sign gives the direction of the mismatch. A positive value means the ledger has more than on-chain, and a negative value means the ledger has less.